**Claude Models on Google Cloud (Google managed): leave out the fast mode beta**

Fast mode on Claude Models on Google Cloud (Google managed) works without the `fast-mode-2026-02-01` beta, and sending it breaks fallback. Any standard-speed request that carries the beta returns a 400 error there. With client-side fallback, the SDK middleware that retries a refused request on another model would send the beta again on its retry. Omit it both when you use the middleware and when you write the retry yourself.